**Claude Code and the OS identity broker**

The OS identity broker is the operating system's built-in Microsoft Entra sign-in component. Claude Desktop on 3P can sign in through it, but Claude Code in the terminal cannot. For an organization that manages Claude Code in the terminal from the Enterprise Admin Console and whose connection has its sign-in flow set to `broker`, an administrator switch named **Allow Claude Code to sign in with the browser instead of the Entra broker** moves Claude Code to browser sign-in. Claude Desktop is unaffected and continues to sign in through the broker.